Scrolling through hours of container output to find one test request was wearing out a developer at a ski resort, whose lift-status MCP server had just been connected to claude.ai. The setup is a Claude Enterprise MCP tunnel running with Docker Compose on a Linux host, and one command narrows the output of the stack's proxy, `mcp-proxy`, to what matters:

```bash
docker compose logs --since 2m mcp-proxy | grep "request completed"
```

The `grep` keeps only `request completed` lines. The `--since 2m` part limits the output to the last two minutes, so the command has to run within 2 minutes of the tool call that a member asked Claude to make. Run it later and the call's line falls outside the window. In the result, match `request_host` to the connector's hostname and look for `status` `200` or `202`.